A free year of the Claude Team plan, API credit, partner offers, and office hours make up the set of benefits that Anthropic announced on October 6, 2026. The Claude changelog presented the four as an expansion of what members could get, and the program that they belong to is Claude Startups. One week later, Anthropic added a note that it was not accepting new applications at that time.